**How many automatic retries does the Claude SDK thread helper make when a stream dies mid-answer?**

None. When a stream ends partway through, the helper for message threads (beta) keeps the blocks that finished plus whatever text arrived, and leaves the decision to you.

If you send your next message, it goes out with the full conversation in a new create request. If you want the interrupted turn run again instead, call `send()` with no messages (`Send()` in Go and C#, `send_message()` in Ruby).

Check how the kept part ends. Trailing tool calls need answers in your next message, except with a strict tool or a JSON output format: there, don't run the calls, and create a new thread that leaves the response out.